Labeling the x-axis stumps a developer at a car dealership group. His vehicle-description writer has called the Claude API for a long time, and he is charting Anthropic staff views per month. He wonders whether months before sign-up should show zero.

They should be marked as not reliably covered. Access Transparency, which reports human views by Anthropic personnel as `anthropic_access` events on the Compliance API Activity Feed, covers access to content written to the Claude API on or after the organization's enrollment date. It is not guaranteed to be retroactive. Events about older content still in the retention window might appear, so his importer should accept them, but their absence proves nothing.

The chart's dependable range begins at the enrollment date. He should also allow for a possible delay of up to 2 hours between enablement and content being covered.